Retries in the Claude API's OpenTelemetry export apply to a fixed set of failures. When a span delivery to a destination (a configured OTLP endpoint) fails, the API tries again later, a limited number of times, in these cases:

- a timeout
- a connection, TLS or DNS failure
- an invalid address
- a `408`, `429` or `5xx` response

Other failures are not retried.